**First week as Primary Owner, and I've been handed an exposed MCP tunnel token string. Where do I click in Claude Enterprise?**

Open **Organization settings > Tunnels** in claude.ai and go to the tunnel's page. Look under **Setup tokens** or **Connect tokens**, depending on the kind of token, and find it by its partial **Token** value. Then open its three-dot menu and select **Revoke**.

Expect a side effect with a connect token: each cluster or host that uses it disconnects until it gets a new one. If the revoke fails twice, switch to the procedure for a compromised MCP tunnel. If it succeeds, continue to the check of certificates and tokens. Research preview tunnels and exposures beyond one kind of token have their own procedures.